**Q: Every non-official plugin shows as `third-party` in our Claude Code OpenTelemetry backend. Can I still tell whether that's one plugin or twenty without turning on real names?**

You can. The `claude_code.plugin_loaded` event, emitted once per enabled plugin at session start, includes a `plugin_id_hash` attribute that still identifies each plugin by default, even when `plugin.name` and `marketplace.name` are redacted to `third-party`. Count the distinct `plugin_id_hash` values on those events and you have the number of distinct third-party plugins in your fleet. You only need `OTEL_LOG_TOOL_DETAILS=1` if you want the actual names as well.